An apply job that ends with a push to its own trigger branch risks launching itself once more. This is the shape of a GitHub Actions workflow for the `ant` CLI's `ant apply`: it runs on pushes to `main`, syncs Claude API resources, and commits the lockfile `claude-lock.json` back to `main`. To keep the lockfile commit from causing another run, name the file under the trigger's `paths-ignore` key.

```yaml
push:
  branches: [main]
  paths-ignore: [claude-lock.json] # so the lockfile commit doesn't start this workflow again
```